**`anthropic`: the default provider value**

`anthropic` is what `inference.provider` holds on a self-hosted Claude Managed Agents server until you change it. Under that value, the server sends its model calls to the Claude API and authenticates with `ANTHROPIC_API_KEY`. Four other values move the calls elsewhere: `bedrock` to Amazon Bedrock, `vertex` to Claude Models on Google Cloud (Google managed), `foundry` to Microsoft Foundry, and `gateway` to a model gateway that you run yourself.